**Network requirement for Claude Desktop SSH sessions**

The network requirement for an SSH session applies to the remote machine, where Claude Code runs while you work in Claude Desktop. That machine needs the network access that Claude Code requires. One case adds a setup step: when the remote machine runs Linux and needs a proxy or a CA certificate, you set that proxy or certificate for SSH sessions.